**Q: I figured a company like JetBrains would modify a frontier model itself to make it safer before rolling it out. Isn't that what they do?**

No. In an interview about Claude Fable 5 that Anthropic published on August 13, 2026, JetBrains CTO Vladislav Tankov said, "We're not a company trying to create the safest model ourselves." JetBrains expects that red teaming (adversarial testing of the model) and everything else done on Anthropic's side is enough to believe the model is safe. Its own effort goes into a systematic approach to deployment, which Tankov described as the area where JetBrains can guarantee safety. That means creating the infrastructure and the safety net around the model and its harness, the software that runs it, rather than tweaking the model.